An empty store leads to different handling depending on the response, as a sample first run of the Compliance API's daily Security posture check shows. With `descriptive` and a `null` `attestation`, rule S4 skips the entry; that is `allowed_invite_domains`. With an `attestation` whose `state` is `review_due`, row 10 gives Look into and an immediate, unreviewed stand-in placeholder; that is `oauth_conditional_access`. By contrast, a stored `attested`/`accepted_risk` activity facing `failed_check_accepted_risk`, `in_force` and an equal time earns row 1's Match, the result for `directory_sync_enabled`.